**How low can the compaction trigger go?**

*I'd like Claude to summarize my conversation at around 30,000 tokens to keep context tight. Is that allowed, and what's the default?*

A value of 30,000 is below the floor. For threshold compaction on the Messages API (beta, header `compact-2026-01-12`), the trigger is the input token count at which the API starts summarizing older context. It defaults to 150,000 tokens and must be at least 50,000. The earliest setting you can use looks like this in Python, passed as the request's `context_management` argument:

```python
context_management = {
    "edits": [
        {
            "type": "compact_20260112",
            "trigger": {"type": "input_tokens", "value": 50000},
        }
    ]
}
```

Omit `trigger` and compaction starts once input reaches 150,000 tokens.